A lawyer who has just joined a software company's legal team wants to check on employees' open leaves. She wonders whether she has to type in employee names, date ranges or a file path each time she asks for the check.

She doesn't. The `leave-tracker` skill in the `employment-legal` plugin, published in Anthropic's anthropics/claude-for-legal repository on GitHub, takes no arguments. The whole invocation is:

```
/employment-legal:leave-tracker
```

Nothing more is needed because the skill draws its data from one of two places: a connected HRIS (the company's human resources information system) or a file named `leave-register.yaml`. Its argument hint states this directly: "[no arguments — works from HRIS or leave-register.yaml]". From that data, the skill checks open leaves with hard legal deadlines and surfaces the ones requiring a decision or action.